**Crowded before the first message**

Yuki, a platform engineer, has connected her company's internal agent on the Claude API to dozens of tools for ticketing, deployment and billing. The descriptions of those tools occupy a large share of the context before a user types anything. She has been hand-picking a shorter list for each team.

Tool search is the feature for this. It trims tool-definition bloat in the context window when an agent has many tools.

Yuki's problem lies in definitions, not results, so the features aimed at tool output address something else. Tool-result clearing drops old, re-fetchable output after calls are made, and programmatic tool calling (PTC) keeps large results out of context by running tools inside a model-authored program. Trimming matters even below the hard limit because of context rot: as tokens in the window increase, accurate recall from that context decreases.